A newly hired office coordinator at a landscaping firm, Devon, keeps asking Claude how to handle tasks at work. General advice does not help much, because Devon needs to know how this particular firm does things, and the firm keeps that knowledge in Trainual.

The Trainual plugin on the Claude marketplace addresses this gap. According to its listing, connecting Trainual to Claude gives "answers grounded in how your company actually works". The listing names three areas that those answers cover: Training, Operations, and Performance.

One condition applies in all three areas. Access follows the user's Trainual permissions, so Devon's answers draw on the material that Devon's own permissions in Trainual allow, and a colleague with different permissions has access according to those. The connection starts from the "Add to Claude" button on the listing.